A part-time bookkeeper for a landscaping firm looks at the company's Zoho Books record through the connector and sees the number 3 where the start of the financial year should be. He reads it as March and nearly places the year end at the end of February.

That reading is off by one month. In the Zoho Books connector, `get_organization` returns `fiscal_year_start_month` as a zero-based month index, so counting begins at `0` for January. The Zoho Books reference in the month-end-prep skill, part of Anthropic's small-business plugin, gives the rule: the year end is the last day of the month before the indexed month.

For this firm, `3` means April, so its financial year ends on 31 March. A value of `0` means the year starts in January and ends on 31 December.